Seeing Anthropic's support chat app in a browser on your own machine means visiting http://localhost:3000, the address where its development server is reached. That server is started with `npm run dev`. Three things come before it: cloning the repository, installing dependencies with `npm install`, and setting up the environment variables. This is the Getting Started sequence for the Claude Customer Support Agent quickstart in anthropics/claude-quickstarts.